**Q: We're on Claude Enterprise, and I'd like to chart how many tokens our organization uses per day, ideally split by model. Is there an API call for that?**

Get Token Usage Over Time does this: `GET /v1/organizations/analytics/usage_report`. It returns token usage across a date range in time buckets of a minute, an hour or a day. You can break each bucket down by one or more `group_by[]` dimensions, such as product or model:

```
GET /v1/organizations/analytics/usage_report?starting_at=2026-03-01T00:00:00Z&bucket_width=1d&group_by[]=model
```

The endpoint is for organizations on a Claude Enterprise plan and needs an API key with the `read:analytics` scope. It is also marked legacy. If your chart is a new integration, build it on `GET /v1/organizations/analytics/usage` in the Usage and Cost Analytics API instead.